`autoUpdatesChannel`, the Claude Code setting that selects the `"stable"` or `"latest"` release channel, is ignored by Homebrew installs. On Homebrew the cask decides the channel: `claude-code` tracks stable and `claude-code@latest` tracks latest. The `claude update` command does not follow the setting there either, and defers to Homebrew's own upgrade command:

```bash
brew upgrade
```